When should ineligible customers' traffic leave a shared account, project, or subscription where they already use the covered Claude models? Before you accept the terms, or immediately if acceptance has happened. The one alternative is a model for which Anthropic gave you a later date, whose traffic may be moved by then. This timing applies on Microsoft Foundry, Amazon Bedrock, and Claude Models on Google Cloud (Google managed), because zero data retention (ZDR) there can span the whole container and can start at any moment once the Platform Zero Data Retention terms are accepted.